"AI Fluency for small businesses" is built on an earlier Anthropic course, "AI Fluency: Framework & Foundations." This Claude Academy course adapts that material specifically to the small business setting. Three factors make that setting distinct for AI collaboration: limited resources, business accountabilities, and customer experience, each of which raises its own considerations.